The Safety Cases API and the Safety Case file can describe the same close with different detail. In Enterprise Frontier Safeguards (beta), a Safety Case is a request from Anthropic to investigate a set of messages. Read through the API on Claude Platform, a closed Safety Case always comes with a reason. The JSON file in your Case bucket makes no such promise: its `status.reason` can be `null`, even in cases where Anthropic has your response.